Rafael, a QA engineer at a logistics company, finds a server he would like to attach to his work account from the terminal. His company is on the Team plan, and nobody there has added this server yet. He asks a colleague whether he can connect it on his own.

The answer depends on his role. In Claude Code, `claude mcp add --web` takes a name and an https:// address and adds a remote MCP server to a claude.ai account as a connector. On Team and Enterprise plans, according to the claude.com changelog entry of Dec 3, 2026, people connect the servers that their organization has added, and Owners can add others.

Rafael is not an Owner, so he asks one to add the server. Once the organization has added it, it is among the servers he can connect.